**Numeric environment variables in Claude Code**

Claude Code's numeric environment variables, such as timeouts, token budgets, and retry counts, accept two alternative spellings of a number. Scientific notation works, so `2e3` is read as 2000. Digit separators also work, so `64_000` is read as 64000. One exception applies: a variable that is documented as taking plain digits only does not accept either spelling, and its value has to be written out as ordinary digits.